Before a staff meeting, a school principal asks Claude to summarize a district policy and receives far more text than she can read aloud. A week later she asks for an analysis of enrollment trends and gets only a few lines. Both results have one cause: when a prompt says nothing about length, Claude has to guess how much is appropriate.

Stating the length explicitly removes the guess. For the meeting she can write "Give me a two-paragraph summary" or "Keep this under 100 words." For the enrollment question, where she wants depth, she can write "I need a comprehensive analysis—length isn't a concern." An explicit length instruction works in both directions, correcting responses from Claude that run too long as well as those that come out too short.